**The `slws_` identifier for a workspace-level setting in Claude Tag**

If the workspace is the settings level that supplies a Claude Tag Slack channel's `environment_id` or `guest_policy`, or adds text to its `instructions`, the Anthropic Terraform provider (public beta) names the workspace with an identifier starting with `slws_`. Slack's own workspace identifier starts with `T` and is a different value. The `slws_` string is read-only, is called `slack_workspace_id`, and is the only attribute of the `slack_workspace` level in the `anthropic_beta_claude_tag_slack_channel` data source:

```
sources.environment_id.slack_workspace
sources.guest_policy.slack_workspace
sources.instructions.slack_workspace
```